A test call, when checking a Keycloak realm that accepts workload authorization grants from a self-hosted Claude Managed Agents deployment, is a tool call that the test agent makes around a temporary configuration change. Two conditions apply to each one. It must run in a new session, and it must use a vault credential with every scope. The conditions cover the call made while the change is in place as well as the repeat call made after the change is undone.